# How to audit a repository for preserved thinking

Models with preserved thinking, such as Claude Fable 5.2 and Claude Opus 5.5, run a prefix check on each thinking block (earlier reasoning) you send back. If `system`, `tools` or a preceding message has changed, the block fails, and the request can get a 400 error. A coding agent can find the code responsible.

## Run the check in Claude Code

Update first:

```text
claude update
```

Then, in the repository that builds your requests, enter this prompt:

```text
/claude-api preserved-thinking-migration
```

## Use a different agent

Give the agent Anthropic's guidance on changing tools or instructions without failing the prefix check. Ask it to repair each spot where the code alters `system`, `tools` or an earlier message from one request to the next.

## Review the paths that touch history

Code that scrubs secrets, personal data or injected text edits earlier messages by design. Confirm that it also deletes all thinking blocks positioned after the first occurrence of the removed material, accepting that Claude then lacks that reasoning. Confirm too that files a user wouldn't expect Claude to trust are sent in a `tool_result` block and nowhere else.

Refusal handling deserves a look as well. No permitted fallback model can read the thinking of the model that refused, so the fallback responds without it. That is no reason to strip thinking from storage, because the model you asked for reads both models' reasoning once the conversation returns to it. A turn holding a `fallback` block has its own rule about which blocks to leave out.